A company with no AI policy, no past impact assessment and no other documents to share can still configure Anthropic's ai-governance-legal plugin. Claude writes a baseline practice profile using only what the user said in the interview, and marks each portion that comes from spoken answers instead of a document it reviewed. Those marked portions are presented as deserving the hardest checking. This fallback for users without seed documents, labeled graceful degradation, is written into the plugin's cold-start-interview skill in the claude-for-legal repository.